# Walkthrough: an event handler for Managed Agents sessions on Go SDK v2

Suppose a Go service watches Claude Managed Agents events (beta), reacts to agent messages, and sometimes interrupts. Moving it to Go SDK v2, which targets Claude API version `2026-10-21`, touches four places. All four follow from one change: required `Type` fields that allow a single value no longer have enum types.

**Step 1: the switch.** The case used to convert an enum constant to a string. Now it names the string directly.

```go
// Before
switch event.Type {
case string(anthropic.BetaManagedAgentsAgentMessageEventTypeAgentMessage):
}

// After
switch event.Type {
case "agent.message":
}
```

**Step 2: your own declarations.** If the service stored the type in a variable, a struct field or a function parameter declared with a removed enum type, redeclare it with the field's new type from the `shared/constant` package.

```go
var kind constant.AgentMessage = constant.ValueOf[constant.AgentMessage]()
```

**Step 3: the interrupt.** `BetaManagedAgentsEventParamsOfUserInterrupt` had only a `type_` argument, so v2 removes it. Fill the union's field with a pointer to the empty struct.

```go
interrupt := anthropic.BetaManagedAgentsEventParamsUnion{
	OfUserInterrupt: &anthropic.BetaManagedAgentsUserInterruptEventParams{},
}
```

Use this technique as well wherever the service called `BetaManagedAgentsCredentialNetworkingParamsOfUnrestricted`, `BetaOutputBehaviorParamOfCreateNew`, or `BetaManagedAgentsMultiagentRosterEntryParamsOfBetaManagedAgentsMultiagentSelfs`, which are removed for the same reason.

**Step 4: the constructors that stay.** Event constructors with other arguments continue to exist. Delete the `type_` argument from calls to `BetaManagedAgentsEventParamsOfUserToolConfirmation`, `BetaManagedAgentsEventParamsOfUserDefineOutcome`, and `BetaManagedAgentsDeploymentInitialEventParamsOfUserDefineOutcome`, and keep the remaining arguments.